Agent Skills has stable status as an API feature on Claude Platform. It lets Claude use organized folders of instructions, scripts, and resources through the code execution tool. Being stable does not make it eligible for zero data retention, abbreviated ZDR: the feature is not ZDR eligible, and Skill data is retained according to the standard policy.